**Prompt cookbook for the `claude-api` skill in Claude Code**

Four requests show the range of the `claude-api` skill, which ships with Claude Code and gives Claude current reference material for the Claude API.

**Recipe 1: build something new.** A plain sentence is enough.

```text
Build a streaming chat UI with the Claude API in TypeScript
```

**Recipe 2: move to a newer model.**

```text
/claude-api migrate this code base to the latest Claude Opus model and re-tune effort
```

For both recipes, the skill pulls in the language-specific documentation that applies and steers the implementation toward current API patterns and best practices.

**Recipe 3: stop invalidating `thinking` blocks.** Open the repository that builds your requests, then run:

```text
/claude-api preserved-thinking-migration
```

This locates and repairs code that edits the `system` prompt, `tools` or messages ahead of a `thinking` block. Expect five steps in sequence: Scope, Find, Measure, Fix and Report. The run sends real Messages API requests that are billed, and it asks for approval first.

**Recipe 4: audit an agent on Claude Managed Agents (beta).**

```text
/claude-api managed-agents-secure
```

Type the agent's ID after the subcommand. If you leave it out, the skill asks for it. The subcommand is part of the skill bundled with Claude Code, and it checks the agent's settings against the guide "Secure your Managed Agents deployment" without changing anything. It needs a current Claude Code version and the `ant` CLI set up for the agent's workspace.